Tomasz is the finance lead at a furniture importer whose ledger lives in Kick. Before his team adds anything to Claude, he wants to see which parts of the accounting data it has tools for looking up, such as accounts, transactions, categories and journals.

The Kick plugin's listing in the Claude marketplace names its tools one by one. Nine of the query tools, whose names end in `_query`, concern the accounting data itself:

```
financial_accounts_query
transactions_query
categories_query
classes_query
counterparties_query
rules_query
accounting_query
opening_balances_query
journals_query
```

Each name points to its subject, so `opening_balances_query` concerns opening balances and `counterparties_query` concerns counterparties. Tomasz can check these against his team's needs at claude.com/marketplace/plugins/kick-co, where the listing describes the plugin's purpose as "Search, categorize, edit, and report in Kick."